**We use strict tools and an output format. Does that affect when a long Claude request is able to pause for resumption?**

Yes, either one narrows the possible pause points. In the Resumable Messages beta (header `resumption-2026-10-08`), which continues a stopped turn with a resumption token, four kinds of request can pause only directly after a server tool call or a server tool result:

1. A request with a strict tool
2. A request with an output format
3. A request to a model that can't continue an incomplete block
4. Some requests with `stop_sequences`, though not all of them

Your requests match the first two items. Don't count on them pausing in the middle of other output, and have your code handle stops that come back with no token.